**Q: Walk me through what happens for a single change, say folding one subagent, under single-agent-loop.**

Anthropic's single-agent-loop skill (anthropics/single-agent-loop-kit) gives Claude the same routine for every change in the plan:

1. Make the one change on its own branch or commit.
2. Run the eval as the next variant, a numbered version of the system such as `v1`.
3. Run `scripts/compare.py` against the last variant that was kept.
4. Check in with the comparison and a recommendation to keep, fix or revert, or to rerun when the result is unclear.
5. Tick the item in `single-loop/PLAN.md` and fill in its section under "Changes" with the numbers and the decision.

Claude only recommends at step 4. The person makes the call, and that decision is what gets recorded.